**Git errors from Claude Code's `/teleport`**

`/teleport` in Claude Code has requirements on the local git checkout, and it can report problems with the git stash, where git keeps changes that are set aside. The stash messages are:

```text
Nothing was stashed: this checkout has a MERGE_AUTOSTASH record
Nothing was stashed: refs/stash is set, but git lists no stash entries
the stash list holds something /teleport did not put there
```

`Branch '<branch>' was not checked out` is another teleport requirements error.